**How do I switch Claude off in one noisy Slack channel through the API? I assumed it was opt-in everywhere anyway.**

It isn't opt-in by default. In the Claude Tag API (beta, Claude Enterprise only), the boolean `enabled` setting controls whether Claude is on, and it resolves to `true` when no level sets it. The levels are the channel, then its workspace, then your organization's Slack defaults, and the nearest one with a value decides.

To turn Claude off in that channel, call Update Slack Channel with:

```json
{"settings": {"enabled": false}}
```

The channel is the nearest level, so its `false` applies even if the workspace says `true`. Some channels, such as one shared across a Slack Enterprise Grid, can have one more level.